The compelling question and formative task of a Social Studies lesson are meant to rest on the real wording of a standard, not on a paraphrase. For that reason the statement text is quoted verbatim in the lesson plan header, under `**Standard:**`, after the authoritative version for the topic and grade band is found in the Learning Commons Knowledge Graph. Anthropic's `k12-lesson-plan-creation` skill, in the k12-teacher-skills repository, gives Claude these directions.